**Parameter rules for MCP tools in Claude Code settings**

`mcp__github__create_pull_request(repo:acme*)` is an example of a rule that targets one parameter of an MCP tool, meaning a tool that an MCP server provides. Here the tool is `mcp__github__create_pull_request`, the parameter is `repo`, and the pattern is `acme*`. Claude Code 2.1.352 added support for rules of this form in settings files, for deny rules and ask rules.

```
mcp__github__create_pull_request(repo:acme*)
```